**`offline_access` and pinned scopes in Claude Code**

`offline_access` is an OAuth scope that Claude Code adds by itself under one condition: the authorization server for a Model Context Protocol (MCP) server advertises it in `scopes_supported`. Claude Code then appends it to the scopes pinned in `oauth.scopes`, the setting that fixes which scopes are requested during authorization. The addition lets the access token be refreshed without a new browser sign-in.